**The `data` directory of a Docker Compose MCP tunnel**

The `data` directory sits inside the deployment directory of a Claude Enterprise MCP tunnel stack. The `setup` service mounts it at `/data`, and the other services mount individual files from it, such as `tls.crt`, `tls.key` and `connect-token`. It has mode `0700`, owner 65532 and group 65532, which match the `user: "65532:65532"` setting in the Compose file.

```bash
sudo install -d -m 0700 -o 65532 -g 65532 data
```